Every month an engineering director asks how much his teams use Claude Code in the desktop app, and a platform administrator answers with a survey. She would prefer data sent to the company's OpenTelemetry collector.

To export telemetry from Code tab sessions in Claude Desktop, she sets `CLAUDE_CODE_ENABLE_TELEMETRY` and the `OTEL_*` variables in the `env` block of the organization's Claude Code managed settings, the administrator-set keys that override project and user settings. The admin console's OpenTelemetry form for Cowork won't do this, since it covers Cowork sessions only.

She also has to check delivery, because local, cloud and SSH sessions read managed settings from different sources. Files deployed to a device don't reach cloud sessions, which receive server-managed settings. An SSH session reads the managed settings file on the remote host unless a higher-ranked source takes priority.